A tour operator runs separate assistants for cruises, safaris and rail trips on Claude Managed Agents. Its developer would like everything about the safari assistant to be visible in one place, instead of spread over one folder per resource kind.

`ant apply`, the file-sync command of the `ant` CLI (2.18.0 or later), accepts one directory per agent:

```
agents/safari/agent.md
agents/safari/environment.yaml
agents/safari/vault.yaml
agents/safari/deployment-weekly.yaml
```

A file named for its kind alone, such as `agent.md` or `environment.yaml`, takes the directory's name, here `safari`. Deployment files follow the pattern `deployment-<name>.yaml`. The vault file, which describes the container for credentials, needs extra care: a filename never makes a vault, so outside `vaults/` the file `vault.yaml` has to declare `type: vault`.